**Sampling low scores versus reviewing all the zeros**

*I spot-checked five of the worst baseline cases in my Claude app's eval. Two were zeros and looked legit. Can I extrapolate to the other zeros?*

No. A handful is enough for the grading spot-check on the lowest-scoring cases, but zero-scoring cases get complete triage. Classify every one as either a harness error, where the eval machinery failed, or a grader verdict, where the output was actually judged and earned zero. The evidence is in the per-case error field or the errors sidecar, whichever your runner uses to record failures. Remove the harness-error cases from the scored denominator before round 1 of hill-climbing. Cases that the grader really scored zero are not part of that exclusion.